Oleksandr Kovac looks after infrastructure at a logistics firm, and his team now has a dozen tool servers for AI agents. He does not want every assistant wired to every server by hand; he wants something in the middle that brokers those links. He also wants to know which optional protocol add-ons such a middle layer handles.

The place to look is the MCP Extension Support Matrix, the community-maintained page showing which clients implement which official Model Context Protocol extensions. It sorts clients into groups, and the one that fits Oleksandr is "Platforms and gateways". That category is defined as platforms that manage or route connections between MCP clients and MCP servers. Chat assistants and IDEs appear under host applications instead, and libraries for building a client appear under frameworks and SDKs.